**Q: Our big refactor touches thousands of files. A teammate says Claude Approvals simply can't handle a pull request that size. True?**

Not quite. Claude Approvals can evaluate a pull request with thousands of changed files. The risk is that a classifier, whose result a policy condition reads, can come back as `incomplete` on a change that large. Splitting the pull request is how you get an answer from the classifier.

There is also a point where a pull request has too many changed files for Approvals to list. Under an enforced policy, GitHub then shows the **Claude Approvals** check as **Action required**, with the title **Change too large to evaluate**. The fix in that case is the same: split the pull request.